"Answer the ad-hoc data question" is an example task for Claude Cowork, Anthropic's product for handing off work to Claude. It returns three things: the query, the chart, and the plain-English answer. As with other Cowork tasks, you brief Claude on the question, step away, and come back to review what it delivered.